**Custom tool calls that a Managed Agents client must not execute**

Some custom tool calls in a Claude Managed Agents (beta) session need nothing from the client: no execution and no reply. The server supplies an error result on its own and closes them. Submitting a `user.custom_tool_result` for such a call changes nothing. A client recognizes the case by reading the `agent.custom_tool_use` event, where the `evaluated_permission` field holds the value `deny`.